**Annotated code: what one request says, and what it leaves unsaid**

This call, written with the Anthropic TypeScript SDK (`@anthropic-ai/sdk`), enables a Claude API beta feature named context editing.

```typescript
const client = new Anthropic();
const response = await client.beta.messages.create({
  model: "claude-opus-5-6",
  max_tokens: 1024,
  messages: [{ role: "user", content: "Hello, Claude" }],
  betas: ["context-management-2025-06-27"]
});
```

**`client.beta`.** Beta features arrive before general release so that developers can test them and give early feedback. Most of them, though not necessarily all, are reached through this property of the client.

**`betas`.** Calling a method under `beta` is half of the job. A particular feature is switched on by listing its beta header in this field. Context editing's header is `context-management-2025-06-27`, and its wording differs from the feature's name.

**Not visible: the API version.** Every Claude API request uses an API version, yet no line above sets one. The SDK uses whichever API version was current when its major version was released. Version 1.0.0 is the first to use `2026-10-21`. To move this call to a new API version, upgrade the package to a new major version.

**Also not visible: the effect of a minor upgrade.** The package generally follows SemVer (semantic versioning), and backward compatibility is taken seriously. Three kinds of backward-incompatible change may still ship in a minor version: changes that affect only static types and leave runtime behavior intact, changes to internals that are technically public but not intended or documented for outside use, and changes not expected to affect the vast majority of users. A new compile error after a minor upgrade can therefore be a types-only change.